Reading the identity token a Google Cloud workload actually receives is the first verification step for Workload Identity Federation with the Claude API, ahead of running the token exchange. From within the workload, `curl` requests the token from the metadata server and `jq` decodes it:

```bash
curl -sS -H "Metadata-Flavor: Google" \
  "http://metadata.google.internal/computeMetadata/v1/instance/service-accounts/default/identity?audience=https://api.anthropic.com&format=full" \
 | jq -rR 'split(".")[1] | gsub("-";"+") | gsub("_";"/") | @base64d | fromjson'
```

In the output, look for `https://accounts.google.com` under `iss` and `https://api.anthropic.com` under `aud`, then compare the service account address under `email` with the one in your federation rule.